The `session.budget_reached` event, among the beta webhooks of Claude Managed Agents, reports two things together: the session reached its budget, and it paused. It fires no more than once for each budget value that you set. Changing the budget arms the event again, so a session whose budget has been changed can send it another time when it reaches the new value.